**Is the first content block always thinking?**

*I enabled adaptive thinking on `claude-opus-5-6` with tools, so I figured `response.content[0]` is always the thinking block. Safe to hard-code?*

No. In a Claude Messages API response that uses adaptive thinking and makes a tool call, the thinking block does come first when one exists. However, `claude-opus-5-6` can skip thinking when its next step is obvious, so some responses have no thinking block at all. Code that reads position zero as thinking would then be looking at a different kind of block.

Check each block's type instead, as in this Python SDK code:

```python
for block in response.content:
    if block.type == "thinking" and block.thinking:
        print(block.thinking)
```

This version works whether or not the response contains a thinking block.